**The Claude Haiku 5.5 tokenizer**

The tokenizer in Claude Haiku 5.5, the part that splits text into tokens, produces more tokens for the same text. Anthropic listed this among the differences that code written for Claude Haiku 4.5 runs into when it moves to the new model, which launched on October 7, 2026. Token counts recorded with Claude Haiku 4.5 therefore understate what identical text comes to on `claude-haiku-5-5`, so they should be measured again on the new model.